Jonas freelances as a web developer and belongs to two organizations, his own and a client's. In a Claude Code cloud session he asks Claude to look at a page in his browser, and Claude reports that the browser can't be reached, although Chrome is open.

The feature involved is Claude in Chrome, which reaches the browser through an extension. Claude Code 2.1.293 (October 7, 2026) improved the message shown in cloud sessions when the browser can't be reached. For someone who belongs to more than one organization, it began saying that the extension must be signed in to the same organization, and how to change that. Jonas should check which organization the extension is signed in to and, if it differs from the one his session uses, follow the steps in the message.